**Our team uses MongoDB Atlas Stream Processing. If I understand correctly, the MongoDB (Self-Managed MCP) plugin for Claude has a skill for that, and it goes as far as tier sizing. Is that right?**

Yes, that is right. The skill is `mongodb-atlas-stream-processing`, one of seven in the MongoDB (Self-Managed MCP) plugin in the Claude marketplace. According to the listing, it manages MongoDB Atlas Stream Processing workflows, abbreviated ASP. Its description names five areas that it handles: workspace provisioning, data source/sink connections, processor lifecycle operations, debugging diagnostics, and tier sizing. Tier sizing is the last item on that list, so it falls within the skill's stated scope.